# News, Estimates and Sector Intelligence in the S&P Global Earnings Preview Skill

The `earnings-preview-single` skill belongs to the partner-built S&P Global plugin in Anthropic's `anthropics/financial-services` GitHub repository. It directs Claude to produce a four-to-five-page equity research preview of one company's upcoming earnings report. Phase 4, titled "News, Estimates & Sector Intelligence", uses the `search` tool of Kensho Grounding, one of the skill's two permitted data sources. Five queries are prescribed, on earnings estimates, analyst ratings, risks, recent news and sector outlook, and none may be skipped.

The first query concerns expectations: "[TICKER] earnings estimates consensus EPS revenue upcoming quarter". From its results Claude is to note consensus earnings per share (EPS), consensus revenue, and the direction in which estimates have been revised over the last 90 days.

Two further queries cover analyst sentiment. "[TICKER] analyst ratings price target upgrades downgrades" is meant to supply recent upgrades and downgrades, the range of price targets, and summaries of the bull and bear theses. "[TICKER] risks bear case concerns investors" is meant to supply the key debates, the bear arguments and the swing factors for the upcoming print, meaning the earnings release.

After a fourth query on company news, the fifth widens the view beyond the company. Searching "[company industry/sector] sector outlook trends", Claude is told to capture tailwinds and headwinds at the sector level, macro data and competitive dynamics.

One rule, labelled critical, applies to all five searches. According to the skill, every Kensho `search` result comes with a source URL for the underlying article, report or data page, and Claude must record that URL next to each finding.